The facilities team asks whether AI can draft maintenance checklists for office equipment. No personal data is involved and nothing is launching to customers. The legal ops analyst handling the request has seen memos padded with every possible referral and wants to know whether this triage will come back the same way.

The use-case-triage skill in Anthropic's ai-governance-legal plugin (claude-for-legal repository) defines two cross-plugin handoffs: one to privacy when personal data is involved, and one to product counsel when the use case is a new product feature with AI. Its instruction to Claude is: "Only flag handoffs that are actually relevant. Don't append both as boilerplate to every triage." For a request meeting neither trigger, like the checklist one, neither referral belongs in the output.